**Reference sheet for writing detection rules on the Compliance API Activity Feed**

A rule can only fire on entries its key receives. Two categories decide this under a parent organization. *Copied* types get a duplicate entry in the relevant linked organizations. *Account-level* types belong to a member's account and have a `null` `organization_id`. Some types are both.

| Type | Account-level | Copied to |
| --- | --- | --- |
| `sso_login_succeeded` | No | Member's organizations |
| `magic_link_login_succeeded`, `social_login_succeeded`, `user_logged_out` | Yes | Member's organizations |
| `sso_login_failed`, `magic_link_login_failed` | No | Organizations of the member with that email address |
| `account_deleted` | Yes | Not copied |
| `trusted_device_enrolled`, `trusted_device_credential_rotated`, `trusted_device_revoked` | Yes | Not copied |
| `step_up_authentication_succeeded`, `step_up_authentication_failed`, `step_up_credential_enrolled` | Yes | Not copied |
| `claude_user_settings_updated` | Yes, unless it has an `organization_id` | Not copied |

Besides sign-ins, sign-outs and failed sign-ins, the only other copied group is security setting changes. A `claude_user_settings_updated` entry with an `organization_id` belongs to that organization.

The table settles where common rules run. A rule on repeated `step_up_authentication_failed` entries needs the parent organization's key, because no other key returns account-level activities. A rule on repeated `magic_link_login_failed` entries can run with a key for one linked organization, using its copies. That key sees sign-ins and sign-outs as copies too, in place of the account-level originals. An organization without a parent receives no account-level activities, so rules on them have nothing to match.

Rules about uploads have another signal available: the feed shows the Microsoft Purview sensitivity labels (MIP labels) of files members upload to a chat or project.